**The `this workspace has not been trusted` warning in Claude Code**

When a `claude -p` run or SDK session prints `this workspace has not been trusted` to stderr, Claude Code is skipping settings that would widen what it may do in a folder you never trusted. An interactive terminal session handles the related case differently: with only a parent folder trusted, it brings the trust dialog back and waits for your acceptance before applying them. The settings in question are the project's `permissions.allow` rules and its `additionalDirectories`, both found in `.claude/settings.json`.